A developer maintaining a hospital billing tool has just read through the modernization plan and told Claude he approves it. Now he wants to know what to type. In the code-modernization plugin for Claude Code, the step after approving the Modernization Brief, the plan written by `modernize-brief`, is Phase 1's command.

He finds it in section 3 of `MODERNIZATION_BRIEF.md`, where every phase has a line of this shape naming exactly one build command:

```
Command: /code-modernization:modernize-transform | -uplift | -reimagine      (exactly one)
```

`transform` is a cross-stack module rewrite, `uplift` is a same-stack version bump, and `reimagine` is a greenfield rebuild. He runs whichever one Phase 1 lists. This applies only after explicit approval, and the build commands treat the phase's entry criteria in the brief as binding.